XML tags help Claude parse complex prompts unambiguously. They are especially useful when one prompt mixes instructions, context, examples and variable inputs. Each type of content gets its own tag, which reduces misinterpretation:

```xml
<instructions>Summarize the input in two sentences.</instructions>
<context>The summary is for a weekly team newsletter.</context>
<input>{{TEXT}}</input>
```

Here `{{TEXT}}` is a placeholder for the variable input. The technique applies to current Claude models, including Claude 4.6 and later models and Claude Haiku 4.5.